Before a meeting or session workflow starts, a Zoom integration may need to check the user's device and network. These preflight diagnostics are the job of the Zoom Probe SDK. The Zoom plugin for Claude, a partner-built plugin kept in the GitHub repository anthropics/knowledge-work-plugins, carries background reference material on that SDK as a skill named probe-sdk. Its file path is `partner-built/zoom-plugin/skills/probe-sdk/SKILL.md`.